**My remote job finished hours ago, but the dev box still shows memory in use. How do I get it back?**

A finished Claude Desktop SSH session, which runs Claude Code on a remote machine, can keep holding memory on that machine after the work is done. Archive the session to release it, and do so while Claude Desktop is connected to the remote machine. Make sure the task really has finished first, because archiving a session while Desktop is connected stops any task that is still running. If you would rather not tidy up by hand, turn on the **Archive inactive sessions** setting, and Desktop archives old sessions for you.